The MCP connector brings tools from MCP servers into Claude API requests, and it changes where deferred loading for tool search is set. `defer_loading`, which keeps a tool out of context until Claude discovers it, isn't written on individual tool definitions in this case. It belongs on the `mcp_toolset` entry: once in `default_config` to cover the whole server, or in `configs` to apply to a particular tool.